The hash tile endpoint, `GET /v1/compliance/transparency_log/tile/{level}/{index}`, is part of the Compliance API surface for the Access Transparency transparency log (beta). Its response has the content type `application/octet-stream` and consists of SHA-256 hashes, 32 bytes each, concatenated as the C2SP tlog-tiles specification describes. Hash tiles are the unit that tlog-tiles clients work from when they compute proofs about the log on their own.